`onBreakoutRoomChange` is an event in the Zoom Apps SDK that fires when a user moves between rooms in a meeting with breakout rooms. An app subscribes by passing the event name and a handler function to `zoomSdk.addEventListener`. The breakout room guide in the partner-built Zoom plugin for Claude registers an async handler that begins by logging the event:

```javascript
zoomSdk.addEventListener('onBreakoutRoomChange', async (event) => {
  console.log('Room changed:', event);
});
```